**Q: I treat any HTTP 200 from Claude Opus 5.6 as proof that the output fits my schema. Safe?**

Not safe. When Claude Opus 5.6 or Claude Sonnet 5.6 produces output that never matches its schema, the response is still a 200, and the failure shows up in the stop reason:

```json
{
  "stop_reason": "schema_enforcement_failed"
}
```

Check `stop_reason` for that value before passing the result downstream. Amazon Bedrock reports the same failure differently, as a 400. Code that calls these models both on Bedrock and elsewhere therefore has to handle the condition in two places: in its error handling for Bedrock, and in its success path for the other platforms.